Two tickets reached the help desk at a public library system on the same day. A branch manager had been sent back to the sign-in screen on her Claude account page, and an administrator who looks after several organizations found that the one he had switched to was no longer selected.

Both tickets came from Claude for Government release 2026.12.02.1, which changed browser sign-in for the Admin Console and account pages. After that release, anyone with an older browser session had to sign in again once. A tenant administrator who had switched to another organization also had to select that organization again once. The help desk's answer was short: the branch manager signs in again, and the tenant administrator signs in and reselects the organization he was working in. Each step was a one-time effect of the release.